**What the Claude Code Security Reviewer does**

The Claude Code Security Reviewer, kept in the GitHub repository anthropics/claude-code-security-review, is a GitHub Action that checks the code changes in a pull request (PR) for security vulnerabilities. It uses Anthropic's Claude Code tool for deep semantic, context-aware analysis. Its README opens with a note recommending the Claude Security plugin's GitHub Action instead of this one.

Six features are listed in the README. The analysis is AI-powered and relies on Claude's reasoning, with Opus 5.6 as the default model. Scanning is diff-aware, meaning that on a PR only the changed files are analyzed. Findings are posted automatically as PR comments. The review goes beyond pattern matching to understand code semantics, it works with any programming language, and false positive filtering reduces noise.

A review proceeds in five steps. When a PR is opened, Claude analyzes the diff to understand what changed. It then examines those changes in context, considering their purpose and potential security implications. Third, it generates findings, each with a detailed explanation, a severity rating and remediation guidance. Filtering next removes findings that are low-impact or prone to being false positives. Finally, findings appear as review comments on the specific lines of code.

Among the vulnerability types that the README says the action detects are injection attacks (SQL, command, LDAP, XPath and NoSQL injection, plus XXE) and authentication and authorization flaws (broken authentication, privilege escalation, insecure direct object references, bypass logic and session flaws). Data exposure covers hardcoded secrets, sensitive data logging, information disclosure and PII handling violations. Cryptographic issues include weak algorithms, improper key management and insecure random number generation, while input validation problems include missing validation, improper sanitization and buffer overflows.